The log line reads "400, code: None." It came from a provisioning job at a subtitle translation studio, which had just asked Anthropic to check the Amazon S3 bucket meant for its Claude workspace's safety data. The job prints only machine-readable error codes, so the developer has nothing to go on.

The job called the Admin API's activate request for an External Storage, Anthropic's record of a bucket used for customer-owned storage in the Enterprise Frontier Safeguards (EFS) beta. In Python, that call is `client.beta.organization.external_storage.activate("estrg_01SDCCSbTxrXDpWc1phhtcfK")`. If Anthropic refuses the bucket's AWS account ID, bucket name, or region, this request returns a 400 error with no `error.details.error_code`. The instructions are in the error's `message`, which says what to do. The developer changes the job to log `message` as well, then follows what it says.